The `feedback-analysis` and `keyword-tracking` skills of the AppFollow AI Toolkit plugin for Claude can receive structured app references from another part of the toolkit. That part first finds the app on the App Store or Google Play through the AppFollow MCP (Model Context Protocol), then begins tracking it in AppFollow before passing the references along. It is the `search` skill, also available as the `/search` command.